A subclass-level `execute` override is the single point through which a browser toolset driver's member calls can be wrapped. The browser toolset is in beta in the Anthropic Python and TypeScript SDKs, and a member is one browser operation, such as `navigate`. Statements ahead of the parent's `execute` form the before hook, and statements following it form the after hook. The override has a side effect: the SDK then counts every member as implemented, so disable whatever the driver can't serve through `configs` first.

```python
class HookedBrowser(MyBrowser):  # MyBrowser is your driver class
    def execute(self, context, name, input):
        # before hook
        result = super().execute(context, name, input)
        # after hook
        return result
```